# Code review: adding date arithmetic to a Claude API assistant (Python)

**Change under review.** The author adds `add_duration_to_datetime` to a reminder assistant modeled on the Claude Academy course "Building with the Claude API". The application already has a conversation loop, `run_conversation`, and a tool router, `run_tool`.

**On the motivation: agreed.** The course points out that Claude isn't perfect at adding durations to dates and times. Handing that calculation to a tool is the right choice for an application that computes reminder dates.

**On completeness: one step is missing.** A new tool needs four things: the function implementation, the tool schema, an entry for that schema in the tools list in `run_conversation`, and a case in `run_tool`. The change covers the first three. The router still reads:

```python
def run_tool(tool_name, tool_input):
    if tool_name == "get_current_datetime":
        return get_current_datetime(**tool_input)
    elif tool_name == "set_reminder":
        return set_reminder(**tool_input)
```

Claude is told about the new tool, yet no branch matches its name, so the function would never run. Please add the case:

```python
def run_tool(tool_name, tool_input):
    if tool_name == "get_current_datetime":
        return get_current_datetime(**tool_input)
    elif tool_name == "add_duration_to_datetime":
        return add_duration_to_datetime(**tool_input)
    elif tool_name == "set_reminder":
        return set_reminder(**tool_input)
```

Every branch has the same shape: compare the name, call the matching function with `tool_input` unpacked as keyword arguments, and return the result.

**On verification.** When you inspect the conversation history, look through all the blocks of each assistant message. One message from the Claude API can contain several blocks, such as a TextBlock of explanation next to a ToolUseBlock, which is the request to call a tool.